A bare `.claude/skills/SKILL.md` is not discovered as a skill by Claude Managed Agents (beta), because it has no skill directory of its own. The opposite mistake fails too: a file nested more than one level down is skipped. When a session scans a GitHub repository mounted through `github_repository` (cloud sandboxes only), it expects exactly one directory between `.claude/skills` and `SKILL.md`.

```
.claude/skills/SKILL.md                      not discovered
.claude/skills/tools/code-review/SKILL.md    not discovered
.claude/skills/code-review/SKILL.md          discovered
```